Li Wen manages Microsoft 365 for a manufacturer whose tenant runs on 21Vianet. She has added her own Entra application's ID to the Claude add-in's file, then sees that she never stated which cloud the company uses. She wants to know whether the file must be redone.

It can stay as it is. Claude for Outlook lets GCC High and 21Vianet tenants omit the `graph_cloud` manifest parameter, because the add-in detects those clouds at sign-in from the authority host that Outlook reports. The `graph_client_id` parameter for her own application is still needed.

Setting `graph_cloud` explicitly is recommended when a compliance program requires the endpoints to be fixed in the reviewed manifest rather than derived at runtime. The value is `china` for 21Vianet and `us-gov-high` for GCC High. DoD tenants cannot omit it and always set `graph_cloud=us-gov-dod`.